After a team replaces static API keys with tokens that expire quickly, a leak does less damage, but trust now rests on the identity provider whose signature is on each JWT. A weak provider means weak authentication to the Claude API. The team should therefore use the provider's existing audit logging, conditional access and workload identity binding alongside federation. Workload Identity Federation is one layer in that defense in depth and does not amount to complete security when used alone.